`output_config.format` is the Claude API setting for structured outputs. It takes over one particular job on models that reject `tool_choice` `any` and `tool` (Claude Fable 5.1 and 5.2, Claude Mythos 5.1 and 5.2, Claude Opus 5.5 and 5.6, Claude Sonnet 5.5 and 5.6): extracting JSON where a forced tool call used to exist for no other reason. A request such as the following returns a 400 on those models, and if its only aim was JSON, structured outputs are the substitute.

```json
"tool_choice": {"type": "tool", "name": "record_order"}
```